Reading through failed test cases for a Claude-powered workout-plan generator, a developer keeps finding plans that look perfectly fine next to a failing grade. The cause is a shortcut: the grading script discarded the model's output, so a second script calls the model again on the same prompts to produce something readable.

Those two calls yield different samples, so the plan on screen is not the plan that was graded. For hill-climbing with `/claude-api hillclimb`, where each round's change comes from reading real failures in a fixed eval, the transcript and the score for a case must come from the same model call. Re-running the model separately to collect a transcript is a mistake to avoid. The repair is one call per attempt, with the transcript, `model`, `usage` and grade dict all saved from that call.